**A pairing code that arrives with a warning**

An outdated Claude Slack app install does not always stop Claude Tag from issuing a pairing code. In some cases `@Claude connect` returns the code and adds a note about the install. To remove the note, a Slack workspace admin opens Claude for Slack, clicks **Add to Slack** so that the app installs over the current one, and approves the consent screen. The note being cleared is the footnote saying that the install "is out of date".